**Honest question from someone nontechnical: does "automated safety monitoring" mean Anthropic employees read our Claude conversations?**

The monitoring itself is done by automated systems that look for patterns of misuse across many requests, and no person sees your content at that step. People come in afterward, when findings are reviewed, and your setup determines who they are.

With Enterprise Frontier Safeguards (EFS, in beta), the reviewers are your own team. The systems analyze data stored in your cloud account, and Anthropic Human Review is always off.

On Anthropic-managed storage, which is storage that Anthropic runs, the answer depends on Anthropic Human Review. When it's on, a small, specialized team at Anthropic can review what automated safety monitoring finds.